**`status="inactive"` in the Claude Admin API (Python)**

`status="inactive"` turns off an API key when passed to `client.beta.organization.api_keys.update`, which identifies the key by its `apikey_...` ID. The same method accepts `name` to rename the key. Either argument does its own job, and one request can set both, as the last line shows.

```python
client.beta.organization.api_keys.update("apikey_...", status="inactive")
client.beta.organization.api_keys.update("apikey_...", name="New Key Name")
client.beta.organization.api_keys.update("apikey_...", status="inactive", name="New Key Name")
```